**Q: I've tried and removed a lot of Claude Code plugins. Some pulled in other plugins automatically, and those leftovers are still installed. How do I clean them out?**

Those leftovers are orphaned auto-installed dependencies, and Claude Code 2.1.121 (April 28, 2026) added a command that removes them:

```bash
claude plugin prune
```

The same release gave uninstalling a matching flag: `plugin uninstall --prune` cascades the removal, so orphaned dependencies are cleared as part of the uninstall. Use `claude plugin prune` for the leftovers you already have, and add `--prune` the next time you uninstall a plugin. Both need version 2.1.121 or later, which you can check with `claude --version`.